**I keep seeing `/setup-zoom-webhooks` mentioned alongside Claude's Zoom plugin. What is it, and when does it come into play?**

`setup-zoom-webhooks`, invoked as `/setup-zoom-webhooks`, is a skill in the partner-built Zoom plugin in Anthropic's GitHub repository anthropics/knowledge-work-plugins. The plugin helps Claude plan, build and debug Zoom integrations, and this skill is its reference for Zoom webhooks, the HTTP deliveries Zoom uses to report events to an app.

It is meant for use after routing to an event-driven workflow. At that stage it supports five kinds of implementation work: subscriptions, signature verification, delivery handling, retries and event-type selection. Someone writing an endpoint that must check Zoom's signatures, or deciding which events to subscribe to, is in its territory.